`option.WithFederationTokenProvider` is one of five options that supply a Claude API credential in the Anthropic Go SDK v2. The other four are `option.WithAPIKey`, `option.WithAuthToken`, `option.WithConfig` and `option.WithProfile`. A client accepts only one of them. Combining a key and a profile sent the API key and logged a warning in v1, but in v2 every request from such a client fails.

```go
// v1: key sent, warning logged. v2: every request fails.
client := anthropic.NewClient(
	option.WithAPIKey(apiKey),
	option.WithProfile("work"),
)

// v2: pass only the one you want
client := anthropic.NewClient(option.WithAPIKey(apiKey))
```